# Scenario: four moments when an action is stopped or approved

A developer works across several Claude surfaces in a day. Each moment below reflects a change from the Claude Code 2.1.268 release notes of September 10, 2026.

In the morning she runs Claude Code in auto mode, and one action is denied. Since 2.1.268, the denial message that Claude received identified the blocking rule and asked Claude to attempt a safer method, and to complete unrelated work, before it stopped to ask her.

Later she opens a local Cowork session set to skip all approvals and points the Artifact tool at a symlinked file. The tool refuses. That release made it decline any local file behind a symlink or outside the session's folders in such sessions, where it had earlier read the file without asking.

After lunch she is in VS Code, working by keyboard. A permission prompt offers to always allow an action, and she presses the Left and Right arrow keys to change where the rule is saved. She then runs "Claude Code: Focus last message" to move focus to the newest message. Both features were added for keyboard and screen reader users.

At the end of the day she asks Claude Tag, which is Claude in Slack, to do something that gets blocked. From that release Claude told people whether the cause was a permission check, missing access, or its own choice to confirm first. It also ran read-only lookups together, such as a Slack search, a thread read and a people search.